`diagnoseAudio`, `diagnoseVideo` and `startToDiagnose` are the diagnostic calls of the Zoom Probe SDK that the Zoom plugin's probe-sdk skill names in its lifecycle pattern. The first two run targeted diagnostics for audio and video. `startToDiagnose` starts the comprehensive network diagnostic, whose stats are streamed to the UI. They occupy steps three and four of six:

```text
3. Run targeted diagnostics (`diagnoseAudio`, `diagnoseVideo`).
4. Run comprehensive network diagnostic (`startToDiagnose`) and stream stats to UI.
```